**Q: We have a dozen people making decks in Claude on a Team plan. Does each of them have to upload our brand assets separately?**

No. On Claude Team and Enterprise plans, the designer or brand owner sets up the design system once, and everyone's work picks it up after that. The design system is the captured set of colors, typography, components, and layout patterns that Claude applies to new designs and decks, and the feature is in beta. Check two things before you start. First, Design systems needs to be on for your organization: it is on by default on Team, and off on Enterprise until an owner enables it. Second, an owner may limit who can publish a design system or set the default.